A research software engineer is setting up a workstation for a protein design group. A scientist has asked whether the reports will say anything about the immune system reacting to the designs, and the engineer needs to know what that depends on.

In the Binder Gauntlet skill (anthropics/life-sciences), the developability checks cover only the computable part of immunogenicity, and the outcome depends on the installed tools. If an HLA class II binding predictor such as NetMHCIIpan, IEDB consensus or MixMHC2pred is installed, and licensed where required, Claude is told to scan 15-mers (15-residue peptides) of the design against a reference DRB1 panel. The skill notes that NetMHCIIpan carries academic/commercial restrictions, so the engineer should confirm the licence. Without such a predictor, Claude lists immunogenicity under "not checked".